**An MIT-licensed bridge to Windows**

The MIT license covers the full source code of an MCP server that enables Claude to interact with the Windows operating system. According to the server's page in the Claude marketplace, it is also lightweight and keeps its dependencies minimal. Both points, the license and the small set of dependencies, appear among the key features of the open-source project Windows-MCP.